**A tool call is waiting, yet the session is still running**

A Claude Managed Agents session (beta) can report `running` even though one of its tool calls needs your approval. This happens in two situations: the session uses async tools, which let the agent continue while a call waits, or the agent has open workflow runs. A client that holds its confirmations until `session.status_idle` can leave such a call unanswered. The fix is to inspect three event types as they stream in, `agent.custom_tool_use`, `agent.mcp_tool_use`, and `agent.tool_use`, and reply right away to any whose `evaluated_permission` equals `ask`.